Asked to document everything they know, experts struggle, since years of career judgment can rarely be put into words on request. Shown one specific case and the agent's conclusion about it, the same experts can point out the error. Anthropic describes this contrast when it identifies expert judgment as the main thing agent evals depend on, in its article "Don't let infrastructure slow down your agent build."